Base64 encoding is not the only way to give Claude an image or a PDF in the Messages API. If the file is available at a URL, the request can point to that address instead of carrying encoded data. The mechanism is the URL source block, which has been supported for images and PDFs since February 27, 2025.